To keep things tidy, a developer of a restaurant reservation service deletes old agent sessions each month. Before every cleanup, the developer copies notes on flagged sessions into a spreadsheet, fearing that the assessments will vanish along with the sessions.

On a self-hosted Claude Managed Agents server, those assessments come from risk detection, the feature in which Claude reviews sessions daily for risky behavior. Risk detection reviews stay in the organization's own database, and they stay there after the reviewed session is deleted.

This has two effects for the reservation service. The monthly cleanup doesn't erase the reviews, so the spreadsheet isn't needed to outlast the deletion. Deleting a session also shouldn't be counted as removing everything about it, because its review remains in the database.